**Is there such a thing as an unversioned call to Claude?**

*Beginner here. My C# snippet has a model and a message, and nothing about versions. Does that mean it's unversioned?*

```csharp
AnthropicClient client = new();

MessageCreateParams parameters = new()
{
    MaxTokens = 1024,
    Messages = [new UserMessageParam { Content = "Hello, Claude" }],
    Model = Model.ClaudeOpus5_6,
};

var message = await client.Messages.Create(parameters);
```

No. Each request to the Claude API uses an API version, and calls made through the Anthropic C# SDK are no exception. Your code doesn't mention one because the SDK supplies it: requests go out with the API version that was current when your SDK's major version was released. With version 13.0.0 of the `Anthropic` package, for instance, this snippet runs against `2026-10-21`. The API version is a separate thing from the model you name in `Model`.